**If I send five tag changes for a Claude project and one is rejected, do I have to work out which four went through?**

No. Update Project Tags in the Claude Admin API (`POST /v1/organizations/apps/projects/{claude_project_id}/tags`, beta for eligible Claude Enterprise organizations) is all-or-nothing. On the project that the request names, either every change applies or none does, so you never end up with four of the five. After a rejection such as HTTP 400 `unknown_tag_key`, correct the bad entry and resend the full set.

A `503` tells you less: that write may have applied. Retrying it is safe.